Slicing a file into line ranges or sections and giving each slice to its own agent is the wrong split in Anthropic's orchestration mode example (Claude API, Python SDK). `claude-opus-5-6` is told to divide by concern, component or question, and to match the total to the request. A focused look at a module a few hundred lines long seldom calls for more than about ten subtasks, whereas auditing a large codebase broadly can warrant a higher number. These instructions form the granularity guidance in the description of the custom `Workflow` fan-out tool.